**A streamed turn holds the SDK helper's message thread**

A streamed turn sent through the SDK message thread helper occupies the thread until the stream is finished with. Message threads are a beta Messages API feature that stores a conversation on the server, and each turn continues from the latest response. Two actions release the thread for the next turn: reading the stream to its end, or closing it. The helper leaves this step to application code in every language that ships it, namely Python, TypeScript, C#, Go, Java, PHP and Ruby.